An Admin API key is the wrong credential for looking up a service account (an organization's named non-human identity) by ID in the Claude API. What works instead is an OAuth access token with the `org:admin` scope, obtained from `ant auth login --scope org:admin` or from a workload identity federation rule. The endpoint with this rule is Get Service Account, reached at `GET /v1/organizations/service_accounts/{service_account_id}`.